The Rate Limits API on Claude Platform has a wider read scope than write scope. It reads limits at two levels, for the organization and for each of its workspaces, and the data matches what the Rate limits page in the Claude Console shows. Its write operations apply to workspace limits: a caller can set a workspace's rate limits and clear them. Provisioning automation can therefore manage those limits from code, with no edits in the Console. The endpoints belong to the Admin API and need Admin API credentials.